**The idecide-presentation-builder skill**

`idecide-presentation-builder` is a skill included in myiDecide Builder, the Claude marketplace plugin made by iDecide Interactive. The skill builds or edits interactive myiDecide presentations directly in the myiDecide Builder at my.idecide.com. It runs a full intake, and that intake includes asking whether the user is building a new presentation or editing one, as well as creating the new presentation.